An elevator maintenance company wants its technicians to join a call with the office from the Android app they already carry on jobs. Tomasz, the engineer assigned to it, has to decide what the meeting screen looks like, how the technicians get in, and how to investigate poor calls.

Scenario 1 in the Android Meeting SDK skill of the partner-built Zoom plugin for Claude, titled "Field-service meeting embed", covers these three decisions. The technician app embeds the meeting in the default UI, so Tomasz has no custom meeting interface to design. For joining, the app uses attendee join tokens that come from the backend, which means his server supplies them. On top of the meeting itself, the app adds device telemetry and service-quality diagnostics, giving him data on the device and on service quality to consult.